A graduate student named Tomás has linked several services to his Claude account and wants to decide once, for future conversations, when Claude picks up the actions those services offer. He has been hunting through each service's page for a switch and found nothing.

The control is in his settings. Claude connectors link Claude to outside services and supply tools, the actions Claude can take there, and one menu sets his preference for when those tools load:

1. On claude.ai or in the Claude desktop app, open **Settings > Capabilities** (claude.ai/settings/capabilities).
2. Open the **Connectors in new chats** menu.
3. Pick **Only when a chat needs them** or **At the start of every chat**.

The choice matters because turning on more connectors can mean their tools fill more of the chat. Tomás is not required to change anything: the menu can stay on its default.